The Vendor AI governance section of the practice profile template in Anthropic's `ai-governance-legal` plugin holds a table of six vendor contract terms: data use, auditability, liability for AI outputs, incident notification, human review rights and model change notification. For each term there are columns for the company's standard, an acceptable fallback and a "Never" position. Below the table, a separate entry called "The one thing" names the vendor AI term that is an automatic no.